"Failed to load WebAssembly module" is a Zoom Meeting SDK Web error caused by the page's Content-Security-Policy (CSP) blocking the SDK's WebAssembly (WASM) files. According to the troubleshooting guide in the partner-built Zoom plugin (anthropics/knowledge-work-plugins), the fix is to add either `wasm-unsafe-eval` or `unsafe-eval` to the `script-src` directive of that policy.

```
script-src 'self' 'wasm-unsafe-eval' ...
```